**Is there an official way to call Claude from Rust, and is it stable enough to upgrade without checking?**

Yes, there is: the Anthropic Rust SDK gives Rust applications access to the Claude API. The library is async, and each request you send and each response you get back has its own Rust type.

On stability, be more careful. The Rust SDK is in beta, and until it reaches version 1.0, a minor release is allowed to contain breaking changes. A minor version bump can therefore require edits to your code, so review and test an upgrade before you ship it.